MCP tool annotations are values that a server provides to help clients understand how a tool behaves. The best practices reference of Anthropic's mcp-builder skill lists four, each a boolean:

| Annotation | Default | Meaning |
|---|---|---|
| `readOnlyHint` | false | Tool does not modify its environment |
| `destructiveHint` | true | Tool may perform destructive updates |
| `idempotentHint` | false | Repeated calls with same args have no additional effect |
| `openWorldHint` | true | Tool interacts with external entities |

The reference warns that annotations are hints, not security guarantees, and that clients should not make security-critical decisions based solely on them.